**Questions and answers: getting a Brightdeck presentation to other people**

*What is Brightdeck?*
It is a plugin found in the Claude marketplace, where it also goes by the name A.I. Slides by Brightdeck. People use it to create PowerPoint-compatible presentations and slides right inside Claude.

*How is a deck made, and what does it contain?*
The user describes the deck that is needed. Brightdeck's listing says the plugin then generates a designed presentation with tables, charts and illustrations.

*Which programs work with the result?*
The listing names PowerPoint, Google Slides and Keynote, and calls the presentation fully compatible with all three. It also says that the deck exports to native PowerPoint (.pptx).

*Which download formats are offered?*
There are two. A presentation can be exported and downloaded as a PowerPoint file (.pptx) or as a PDF.

*Do the slides arrive as pictures?*
No. Brightdeck describes its exports as having fully editable shapes and text rather than flat images.

*Are there tools for sharing as well as for downloading?*
Yes. Four of the tools that Brightdeck lists in Claude concern sharing and permissions. Two have "share" in their names, `deck_share_presentation` and `deck_get_share_link`. The other two refer to permissions: `deck_list_permissions` and `deck_revoke_permission`.